Getting Claude Code to honor a settings file again, after a `claude plugin` command warned that the file is being ignored, depends on who wrote the file. For a file written by a newer Claude Code, the remedy is updating Claude Code. In other cases, repair the error given in the warning's parentheses, and repeat the plugin command only when its change has gone missing from the file. These steps answer the warning that reads `does not load (...), so Claude Code ignores the whole file`.